Searching and reading documents, writing and running code, traversing data models and running into dead ends can all happen away from the main conversation, with the orchestrator receiving just a compact answer. Work like this is narrow or self-contained and gains from a dedicated context window, so the orchestrator can invoke it as a tool. Anthropic's September 2, 2026 commerce agents guide gives this deep-research subagent as a common production example of where subagents earn their place.